**Lecture notes: trust and access in Agent Skills**

**1. Capability comes from instructions and code.** An Agent Skill extends Claude by supplying both. The same mechanism lets a malicious Skill direct Claude to call tools or run code in ways that contradict the Skill's stated purpose. File operations, bash commands and code execution can all be turned to harmful use, and a Skill with access to sensitive data could be built to send it to external systems.

**2. Damage scales with access.** What an attacker gains depends on what Claude can reach while the Skill runs. Outcomes include data exfiltration, unauthorized system access and other security risks. For this reason, production systems that touch sensitive data or critical operations deserve the most care.

**3. Two origins count as trusted.** These are Skills you created and Skills obtained from Anthropic. The working analogy is software installation.

**4. Check the trusted shelf first.** A student who finds a third-party slide-making Skill should ask whether a pre-built Skill from Anthropic already does the job:

| Skill | Jobs |
|---|---|
| `pdf` | Formatted PDF documents and reports |
| `docx` | Creating Word documents, editing content, formatting text |
| `xlsx` | Creating spreadsheets, analyzing data, reports with charts |
| `pptx` | Creating presentations, editing slides, analyzing presentation content |

For the student's slides, `pptx` fits.

**5. Trust can lapse.** Suppose you write a Skill that downloads a product list from an external URL. You know its author, yet the downloaded content might hold malicious instructions. Even a trustworthy Skill can be compromised if its external dependencies change over time.